Two hours into a refactoring session, Yuki needs to reread what she asked Claude several turns ago. She drags the scrollbar in VS Code past long replies and overshoots each time.

The Claude Code VS Code extension has two commands that jump between her own messages. **Go to Previous Prompt** scrolls the conversation to her previous prompt, and **Go to Next Prompt** scrolls to the next one. On Mac the keys are `Cmd+Option+Up` and `Cmd+Option+Down`; on Windows and Linux they are `Ctrl+Alt+Up` and `Ctrl+Alt+Down`.

The commands require Claude Code v2.1.339 or later with the **New Look** setting (`claudeCode.newLook`) on, the setting that changes the design of the chat panel and sessions list. The shortcuts also require Claude to be focused, so from the editor Yuki runs **Focus Input** first.